`name` is a required field in each `auth.issuers` entry of a self-hosted Claude Managed Agents server, where `auth.issuers` lists the OpenID Connect issuers accepted for single sign-on. The field has no default and serves two purposes. It labels the issuer in log lines, and the server records it as part of the creator of each resource.

```yaml
auth:
  issuers:
    - name: corp
      issuer_url: https://login.example.com
      audiences: [agents-server]
      roles:
        - group: engineering
          role: developer
```